A real bug that gets silently dropped is worse, in a recall-focused code review, than a doubtful finding that a filter removes afterward. Saying so directly counters a model's tendency to hold back findings below a stated bar. For Claude Opus 4.8, which might follow conservative review instructions faithfully, the recommended language makes coverage the goal:

```text
Report every issue you find, including ones you are uncertain about or consider low-severity. Do not filter for importance or confidence at this stage - a separate verification step will do that. Your goal here is coverage: it is better to surface a finding that later gets filtered out than to silently drop a real bug. For each finding, include your confidence level and an estimated severity so a downstream filter can rank them.
```